**Q: I want my Claude bot to ask instead of guessing and to back up its advice with standards. Can I just write that down as rules?**

Yes. A role prompt, the prompt that sets up the part Claude plays, can spell out explicit rules for interaction. AcmeBot, an example enterprise chatbot for the sample company AcmeTechCo, has three:

```text
Your rules for interaction are:
    - Always reference AcmeTechCo standards or industry best practices
    - If unsure, ask for clarification before proceeding
    - Never disclose confidential AcmeTechCo information.
```

The first rule covers your wish for standards-based advice, and the second covers asking before going ahead. The third sets a limit on what the bot reveals. In that example the rules sit in the user turn, after the end user's question.